MCP-UI is a community-driven project that, according to SEP-1865 (the MCP Apps proposal created 2025-11-21), demonstrated the viability and value of Model Context Protocol apps built on UI resources. It serves as a community playground for the UI spec and SDK. The project developed the bi-directional communication model along with the HTML, external URL and remote DOM content types. Its adopters include hosts and providers such as Postman, HuggingFace, Shopify, Goose and ElevenLabs.